**Re-sweeping `effort` after a tier drop**

An `effort` re-sweep means running the eval across `effort` settings again once a Claude API workload has moved down a model tier to save cost. The sweep is repeated on the new model rather than assumed from the old one. Both the tier change and the `effort` change are direct trades of capability for cost, so the stepping goes one notch at a time, with the eval checked at every step.